# Identity management for Claude teams: how the Help Center covers it

The Claude Help Center groups its guidance on team identity in one collection, titled "Identity management (SSO, JIT, SCIM)". Its stated purpose is to help you configure single sign-on, provisioning, and directory sync for your team, and it holds 15 articles in total.

The abbreviations in the title map to two setup tasks. SSO stands for single sign-on. A team can have it set up, and the article for that job is "Set up single sign-on (SSO)". JIT and SCIM both belong to provisioning. A team can be provisioned with either one, and a single article, "Set up JIT or SCIM provisioning", covers both. An administrator looking for JIT instructions and one looking for SCIM instructions therefore open the same page, while SSO setup has a page of its own.

The 15 articles sit at two levels. Five are listed directly in the collection, including the two setup articles named above. The other ten are split evenly between two sub-collections organized by identity provider:

- "Setup by identity provider" contains 5 articles.
- "Troubleshooting by identity provider" contains 5 articles.

The names of the sub-collections show how they divide the work. One holds provider-specific guidance for getting a configuration in place, and the other holds provider-specific guidance for diagnosing problems. Two thirds of the collection is organized by provider in this way.